`message.to_dict()` converts a Claude API response into a plain Python dict, and its companion `message.to_json()` serializes the response to JSON. Both are available because the `Message` object that the Anthropic Python SDK returns from `client.messages.create(...)` is a Pydantic model. Pick `to_dict()` for an ordinary dictionary and `to_json()` for JSON output.

```python
import anthropic

client = anthropic.Anthropic()
message = client.messages.create(
    model="claude-opus-5-6",
    max_tokens=1024,
    messages=[{"role": "user", "content": "List three prime numbers."}],
)
print(message.to_json())  # serialize the Pydantic model
print(message.to_dict())  # plain dict
```